**After turning on `--proxy-authorization-command`, `HTTPS_PROXY` inside my Claude Code self-hosted sessions points at localhost, not our proxy. Is that a bug?**

It's intended. With `--proxy-authorization-command` or `--proxy-authorization-file` set (Claude Code v2.1.238 or later), the runner launches its own listener, a forward proxy on `127.0.0.1`. It does this before registering with the control plane, and if the listener fails to start, the runner exits.

Whichever of `HTTPS_PROXY` and `HTTP_PROXY` you set gets rewritten to point at that listener. The runner, its lifecycle hooks, and every session receive the rewritten value, and the listener attaches the `Proxy-Authorization` header before forwarding to your real proxy. The header value never appears in the runner's logs. Self-hosted environments are in public beta on Team and Enterprise plans.